# Timeline: The Life of One User's Zoom Tokens

This timeline traces a single user's credentials through the app described in the Zoom plugin's guide "Building a SaaS App with Zoom OAuth Integration". The plugin is partner-built and lives in Anthropic's knowledge-work-plugins repository.

**At the OAuth callback.** The app exchanges the authorization code for two tokens, an `access_token` for calling Zoom APIs and a `refresh_token` for obtaining new tokens later. Both go onto the user's database record in encrypted form, as `zoom_access_token` and `zoom_refresh_token`. The field `token_expiry` is set to `Date.now() + 3600000`, one hour ahead.

**While the access token is valid.** Routes that use `zoomTokenMiddleware` load the session's user and check `token_expiry`. The token has not expired, so the middleware decrypts the stored access token into `req.zoomToken`.

**After the access token expires.** The same middleware now takes its other branch. It refreshes using the stored refresh token, saves the new tokens, and puts the new access token in `req.zoomToken`.

**When the refresh token itself has expired.** According to the guide, error code 4735 during a refresh signals this condition. The app should prompt the user to authorize again, which in the example means redirecting them to `/connect-zoom`, the route that starts Zoom authorization.

**If the user revokes access.** The app's webhook endpoint listens for Zoom's `app_deauthorized` event. It reads `payload.user_id` and deletes that user's stored Zoom tokens. For setting up the webhook, the guide points to the plugin's `webhooks` skill.